**How were CrossBeam's features chosen? I'm guessing the builder just brainstormed with the AI until the ideas looked good.**

The Code with Claude session description on claude.com gives a different account. It says that every feature of CrossBeam, an AI permit review system, traces to a recorded conversation with a domain expert, meaning a person who knows the field the product serves. The session presents this as the "listen first" method, an approach to knowing what to build. CrossBeam's builder was a personal injury lawyer with no coding background, and by the description's account each thing the system does can be followed back to one of those recorded expert conversations.